**Claude's sign-in metadata looks contradictory to me: it publishes a PAR endpoint yet says the `request_uri` parameter isn't supported. Which one is true?**

Both are. In the discovery document for signing in with Claude (beta), `request_uri_parameter_supported` is `false` for one reason: `auth.claude.com` doesn't fetch an authorization request from a URL that your app hosts.

A pushed authorization request (PAR) works differently. Your app sends the parameters to `https://auth.claude.com/v1/oauth/par`, and that endpoint hands back a `request_uri`. Putting the returned value in the authorization URL is supported. The `false` flag therefore rules out self-hosted request URLs and leaves PAR available. The only `request_uri` to send is one that the PAR endpoint issued.